**`conversion webhook` errors after the GKE upgrade**

A `conversion webhook` error can appear in the first few minutes when you query `v1beta1` resources during step 1 of the self-hosted Claude Managed Agents move to Agent Sandbox `v1beta1`. The response is to retry. The query covers all four resource types in the `cma` namespace:

```bash
kubectl -n cma get sandboxes.v1beta1.agents.x-k8s.io,sandboxclaims.v1beta1.extensions.agents.x-k8s.io,sandboxtemplates.v1beta1.extensions.agents.x-k8s.io,sandboxwarmpools.v1beta1.extensions.agents.x-k8s.io
```

Once it returns with no error, go on to step 2 right away.